`This organization doesn't allow signing in without an API key` is a failure that an admin sign-in with Claude Platform's `ant` CLI can report when it uses the `--admin` flag. Rerun the sign-in commands with `--scope "org:admin"` substituted for that flag:

```bash
unset ANTHROPIC_API_KEY
ant auth login --profile admin --scope "org:admin"
export ANTHROPIC_AUTH_TOKEN=$(ant auth print-credentials \
  --profile admin --access-token)
```

The token produced this way can manage the organization through the Admin API, but it can't call Claude.